# Briefing: what developers lose under Claude Code's HIPAA settings example

The README for `settings-hipaa.json`, the sample managed settings file in the anthropics/claude-code repository, advises administrators to tell developers about these changes before deployment.

**Personal skills, commands and agents.** A developer's own versions no longer load, because `strictPluginOnlyCustomization` stops them.

**The `/goal` command.** It can't run while `allowManagedHooksOnly` is set.

**Personal permission rules.** `allowManagedPermissionRulesOnly` ignores the allow, ask and deny rules in developers' settings files, and it hides the always-allow choices in permission prompts. In a Cowork (local mode) task that asks before edits, Claude can't write to connected folders until allow rules for those folders are added.

**IDE features in terminal sessions.** The file's `deniedMcpServers` key names the built-in browser, computer use and IDE servers, which the MCP allowlist never evaluates. With `ide` denied, Claude Code (local mode) doesn't connect to VS Code or a JetBrains IDE. `/ide`, IDE diff views, selection context and diagnostics all stop working.

**Private package registries inside the sandbox.** Sandboxed commands can't see `~/.npmrc` or the npm, Yarn, Corepack and Bun token variables, so an install that needs a registry token fails there. Yarn 1.x reads `~/.npmrc` on every run and therefore fails whenever that file exists. Files such as `~/.yarnrc.yml` and `~/.bunfig.toml` stay readable because Yarn and Bun can't start without them, so registry tokens should stay in the variables and out of those files.

**Plugins and account skills in Claude Desktop.** With `disableSideloadFlags` on the computer, Claude Desktop passes none of the plugins it manages to Code tab or Cowork (local mode) sessions. Code tab sessions also begin without the skills enabled for the developer's claude.ai account.